**I'm reading through the TypeScript chatbot client in the "Build an MCP client" tutorial. Where do I configure which server it talks to? I can't find a setting.**

It comes from the command line. The `main()` function of this Model Context Protocol (MCP) client treats everything after the script name as the command that starts the server:

```typescript
if (process.argv.length < 3) {
  console.error("Usage: node build/index.js <server_command> [args...]");
  process.exitCode = 1;
  return;
}
const mcpClient = new MCPClient();
```

With no server command, you get that usage line and exit code 1. Otherwise `main()` calls `await mcpClient.connectToServer(process.argv.slice(2))`, checks for an `ANTHROPIC_API_KEY`, and runs the interactive `chatLoop()`. A `finally` block calls `cleanup()`, which closes the connection to the server.